JSON log output is available from a self-hosted Claude Managed Agents server, though plain text is what it emits unless told otherwise. Switching means setting `logging.format` to `json` in place of `text`, or using the variable `CMA_LOGGING__FORMAT`. Verbosity is a separate choice. To log from `debug` upward, or only from `warn` or `error`, replace the default threshold of `info` in `logging.level`, whose variable is `CMA_LOGGING__LEVEL`.